A developer at a recruiting-software company wants Anthropic's list of companies that qualify for zero data retention (ZDR), so that he can compare it with his employer's clients. He can't get it yet, and nobody on the team recalls agreeing to anything.

On Claude Platform, the eligibility list becomes available only after the company accepts the **Platform Zero Data Retention terms**. The person who accepts must be an admin of the organization that creates the company's user profiles. That admin opens the Verification Portal and accepts the terms under **Programs**.

The developer's job is to find out which organization creates the user profiles and ask one of its admins. Timing needs care: accepting too early can give ZDR to clients who aren't eligible, so the team reviews how to separate eligible traffic first.